A blocked Claude Mobile app isn't always silent. Notifications from before the block, from other accounts or organizations, or carrying Anthropic product updates (except in Claude Duet) may appear, and dictation or read aloud sometimes works. Notifications in mobile browsers can include short previews of Claude's responses. Artifacts and some other web content may open in Claude for iOS when the option is Block unmanaged apps. An Android-based computer counts as a mobile device. These are known limitations of the Mobile app restriction setting on Team and Enterprise plans.